Legacy skills, meaning reusable agent instructions developed for models before Claude Fable 5, deserve a review when you adopt the newer model. They are often too prescriptive for Claude Fable 5, and the excess direction can degrade the quality of its output. Existing prompts should be reviewed along with them. For each older instruction, look at how Claude Fable 5 performs by default, and consider removing the instruction if that default performance is better.